Where does an app that signs people in with Claude find the issuer and the signing keys? Both come from a single configuration URL during the beta: `https://identity.anthropic.com/users/.well-known/openid-configuration`. It gives the `issuer` as `https://identity.anthropic.com/users` and points to the key set at `https://identity.anthropic.com/users/jwks.json` through `jwks_uri`. Keys should be fetched from that key set rather than pasted into the app's code. This configuration resource is called the discovery document.